**Q: 403 on `/v1/compliance/organizations/{org_uuid}/settings`. Which permission is missing?**

Check the scopes on your key. That path is the Compliance API's effective organization settings endpoint, which returns the settings enforced for one linked organization. It needs a Compliance Access Key (`sk-ant-api01-...`) carrying the `read:compliance_org_data` scope, and any key lacking that scope gets 403 Forbidden.

A key with only `read:compliance_user_data`, the scope for the user and group-member endpoints, is therefore rejected here. The key type matters as well: an Admin API key (`sk-ant-admin01-...`) also returns 403 Forbidden, because Compliance Access Keys are the only type accepted.